**Q: I already ran infringement triage on a patent matter. Is the claim chart just the same thing again?**

No, they are consecutive steps. In Anthropic's claude-for-legal repository, `ip-legal:infringement-triage` (in patent mode) produces the first-pass flag list. The `/claim-chart` skill in the `litigation-legal` plugin describes itself as "the full chart that comes next." Where triage flags issues, the claim chart parses the asserted patent claims into elements, maps each element against the target (such as an accused product or prior art), and pin-cites every cell to its source. Its priority output in patent mode is the needs-evidence list, which shows the elements still lacking support. The chart remains a draft for attorney review.